**Q: A friend told me the vidIQ connector for Claude has something to do with earnings. Is that true, and are there any housekeeping tools too?**

Your friend is right. The vidIQ listing in the Claude marketplace includes two tools with earnings in their names: vidiq_video_earnings_estimate and vidiq_earnings_calculate. The word order differs between them, since the first begins with vidiq_video_ and ends in estimate, while the second goes straight from the vidiq_ prefix to earnings and ends in calculate. Two further tools on the same vidIQ list have names that refer to no video, channel or trend: vidiq_balance and vidiq_submit_feedback.